**Getting `.env` into a new Claude Code worktree**

A git worktree that Claude creates in Claude Code starts as a fresh checkout, so an untracked file such as `.env` won't be there. To have such files carried over from the main repository, name them with `.gitignore`-style patterns in a file called `.worktreeinclude`. Matching a pattern isn't enough by itself: a file that matches but isn't gitignored is not copied.